**Confirming a name with `BUILTIN_TOOL_NAMES` or `LEGACY_TOOL_NAME_ALIASES` (TypeScript Agent SDK)**

`BUILTIN_TOOL_NAMES` (current built-in tool names) and `LEGACY_TOOL_NAME_ALIASES` (earlier names mapped to current ones) each give you a test for a tool name. Passing either confirms it: the first constant includes the name, or `Object.hasOwn(LEGACY_TOOL_NAME_ALIASES, name)` returns `true`. A name that fails both can still be valid, because `BUILTIN_TOOL_NAMES` leaves out MCP tools and some built-in tools. Both constants are alpha and require Agent SDK v0.3.301 or later.

```typescript
const confirmed =
  (BUILTIN_TOOL_NAMES as readonly string[]).includes(name) ||
  Object.hasOwn(LEGACY_TOOL_NAME_ALIASES, name);
```